The `-p` flag runs the Claude Code CLI in non-interactive mode, and computer use isn't available in that mode. Computer use is the feature through which Claude opens apps, clicks, types and sees the screen on macOS 14 or later. It works only in an interactive session, so leave off `-p` when a task needs the `computer-use` MCP server.